Five to ten recent signed agreements is the requested number, and 20 reveals more clearly where a team's positions actually land. Having fewer than five is no barrier, as the user simply shares whatever is available. That request comes second, after Claude has asked for the team's standard templates, which show where a deal starts before any negotiation. The sequence is scripted in Part 4 of the cold-start interview in the commercial-legal plugin of Anthropic's claude-for-legal repository.